Copying Anthropic's inbound ranges into your network rules is a mistake when you host an AI security server, the HTTPS service that Anthropic calls for Inference hooks verdicts in Claude Enterprise organizations. Those ranges miss part of the address space that the calls come from. Dropping signature verification after setting up an allowlist is a second mistake, since the source addresses also carry other traffic leaving Anthropic. The entries to allow come from the published outbound IP ranges: `160.79.104.0/21` and `153.61.216.0/21`.